**I went through Claude Code's interactive setup wizard for Amazon Bedrock. Where's the one for Microsoft Foundry?**

There isn't one. Claude Code has an interactive setup wizard for Amazon Bedrock and for Google Cloud's Agent Platform, but Microsoft Foundry has none. You configure it with environment variables, which Claude Code reads when you start it. In Bash or Zsh, these two enable the integration and name your Azure resource:

```bash
export CLAUDE_CODE_USE_FOUNDRY=1
export ANTHROPIC_FOUNDRY_RESOURCE={resource}
```

Replace `{resource}` with the resource name alone, such as `my-resource`. You also need Azure credentials (an API key, Microsoft Entra ID, or a bearer token), and you should pin your model versions with variables such as `ANTHROPIC_DEFAULT_OPUS_MODEL`. Then run `claude` from your project directory.